# Helping an agent recognize when a skill applies

For an agent to match a task to a skill, the skill needs text that names its function, states the situations that call for it, and contains specific keywords tied to those tasks. The Agent Skills format allows up to 1024 characters for this text and demands at least one character, so leaving it blank is not permitted. The length limits are strict rules, while covering function, timing and keywords is what the format says authors should do. This text goes in the required `description` field of the `SKILL.md` frontmatter.